A 200 status does not always mean that a service account has left a workspace. When the DELETE targets the implicit default-workspace membership, the Claude API reports 200, performs no action, and the service account stays a member. Code that treats every successful response as a completed removal will be wrong in this case. The call with this behavior is Remove Workspace From Service Account, `DELETE /v1/organizations/service_accounts/{service_account_id}/workspaces/{workspace_id}`.